# Which Skill Attribute to Use: A Decision Guide for Terraform

The `anthropic_beta_skill` data source in the Anthropic Terraform provider, which is in public beta, exposes several values that name a Skill or one of its versions. Each answers a different need.

**To identify one Skill exactly, use `skill_id` or `id`.** Both are strings holding the unique identifier for the skill. The difference is direction: `skill_id` is an optional argument that a configuration passes in, and `id` is a read-only attribute that it reads back. Because the format and length of IDs may change over time, a configuration should avoid depending on a particular ID pattern or size.

**To show a Skill to a person, use `display_name`.** This read-only label is human-readable, stays on one line and runs to no more than 255 characters. It is never missing, since a Skill created without one takes the `name` from its SKILL.md frontmatter. It makes a poor key, however, because display names are not unique.

**To know which version is newest, use `latest_version_id`.** A Skill holds at least one Skill Version, so this read-only value is always set. It is the ID of the newest version, and it is what a `latest` reference resolves to.

The following configuration passes in an identifier and reads back the label and the newest version.

```hcl
variable "skill_id" {
  type = string
}

data "anthropic_beta_skill" "chosen" {
  skill_id = var.skill_id
}

output "label" {
  value = data.anthropic_beta_skill.chosen.display_name
}

output "newest_version" {
  value = data.anthropic_beta_skill.chosen.latest_version_id
}
```